**Filling out a model card for our internal catalog: what input types does Claude Opus 5 take, and where does its knowledge end compared with newer models?**

Claude Opus 5 takes text and images as input and produces text as output. Its training data cutoff is May 2026, and so is its reliable knowledge cutoff, meaning the date through which a model's knowledge is most extensive and reliable.

Every model in the current lineup has a later reliable knowledge cutoff. Claude Fable 5.2 and Claude Haiku 5.5 reach Jun 2026, one month further. Claude Opus 5.6 and Claude Sonnet 5.6 reach Oct 2026, five months past Claude Opus 5.